**The cost of pooling end customers**

Grouping forty of your own customers under one profile means that all forty are affected if the profile is restricted or banned. This exposure comes with an option that Claude Platform gives to non-promptable Enterprise Frontier Safeguards (EFS) offerings, where one profile can stand in for many end customers. The option is the shared user profile, marked as non-promptable, and the reach of a restriction or ban on it is every end customer it covers.